The front end of a furniture-catalog site positions hotspots on a 0-to-1000 grid, so its developer wrote a prompt telling Claude, "Return bounding box coordinates between `0` and `1000`." The hotspots come back unreliable. Claude does not work well when asked for normalized coordinates, meaning values scaled to a fixed range instead of real pixels. Absolute pixel coordinates are what it handles best, and the prompt should request them explicitly and spell out the format:

```text
Return the bounding box of each chair as [x1, y1, x2, y2] (top-left and bottom-right corners) in pixel coordinates.
```

The grid conversion then moves into the site's own code. Each x value is divided by the width and each y value by the height of the image Claude processed, then multiplied by 1000. That is the resized size, without the padding Claude adds to reach multiples of 28 px.